An operations consultant advises two unrelated online retailers, a candle maker and a cycling shop. Both use Fulfil, the ERP for growing e-commerce brands, and both want their teams to ask Claude about orders and stock. She is writing setup notes and needs to know whether the two companies point Claude at one shared address or at separate ones.

They connect separately. With the Fulfil connector for Claude, each merchant connects to their own Fulfil subdomain, the company-specific part of a web address. The candle maker's staff connect to the candle maker's subdomain, and the cycling shop's staff connect to the cycling shop's. Her notes for each client should name that client's own Fulfil subdomain. They can also say that each request runs as the signed-in user over OAuth, with that user's permissions.